The Slack plugin for Claude Cowork embeds Slack-native search and messaging intelligence, according to its listing in the claude.com plugin marketplace. The listing ties a particular result to this design: it says that the plugin transforms Slack into "the interactive layer where agent insights become team-visible work."